Saved SSH and cloud logins became unreadable to sandboxed commands in the Code tab with Claude Desktop v18.57950.2, released on 2026-12-09. The restriction applied to third-party (3P) deployments in which the sandbox is turned on by Claude Code's own settings. An administrator whose commands still depended on those logins could preserve access through Claude Code's managed settings, by giving `parentSettingsBehavior` the value `"merge"` and `sandbox.credentials.preset` the value `"none"`.